**Code review: a live-preview handler for Claude Managed Agents (Python)**

This handler displays agent text from a Managed Agents stream that opted in to live previews, the incremental `event_start` and `event_delta` events sent before the finished `agent.message`. Events are parsed dictionaries, and `render` is the application's own display function.

```python
buffer = {}

def handle(event):
    if event["type"] == "event_delta":
        delta = event["delta"]
        if delta["type"] == "content_block_delta":
            key = event["id"]
            buffer[key] = buffer.get(key, "") + delta["content"]["text"]
            render(buffer[key])
```

**The delta type is wrong.** `content_block_delta` belongs to Messages API streaming. Managed Agents previews use `content_delta`, so this branch never runs. Accumulators ported from the Messages API need rework.

**The key does not exist.** An `event_delta` has no `id` or `processed_at`. It refers to the previewed event through `event_id`, which equals `event_start.event.id` and the buffered event's `id`. Key the buffer by `(event_id, delta.index)`, and create the empty entry when `event_start` announces the `id`.

**Nothing is reconciled.** When the buffered `agent.message` arrives, the handler should match it by `id`, drop the accumulated text, and display the message's own content.

**Failed turns leave previews open.** After an error or an interrupt, the buffered message may never come. `span.model_request_end` still arrives, so add a branch that closes any unreconciled preview at that point.

**A helper already exists.** The Python SDK ships an accumulator helper that implements this accumulate-and-reconcile pattern, as do the TypeScript and Go SDKs. The manual version is needed in the other SDKs, where it is applied to the generated event types.